**Where each `prefix_mismatch_behavior` value belongs: build pipeline, live traffic, monitoring**

A `thinking` block produced by Claude Fable 5.2, Claude Mythos 5.2, Claude Fable 5.1, Claude Mythos 5.1, Opus 5.5+, Sonnet 5.5+ or Claude Haiku 5.5 carries a `signature` that records the `system` prompt, the `tools` and the messages that came before it. The Claude API calls this preserved thinking. If a later request alters that earlier content, the prefix check finds a mismatch, and `prefix_mismatch_behavior` determines what follows.

*The build pipeline* is the natural home of `"error"`. A CI job holds one captured multi-turn conversation for each traffic class (each distinct kind of conversation that the product serves) and replays it with that value. A commit that starts rewriting content already sent makes a replayed request fail, and the build fails with it.

*Live traffic* has two choices. `"error"` fails loudly and fits a service where a mismatch could only be a bug. `"drop_block"` is a stopgap: the reasoning after the edit point is lost, but the service keeps answering. While any measured cause of mismatches remains unfixed, `"error"` is ruled out for production.

Whichever value production uses, the request should carry it explicitly under the header. Defaults vary from model to model and from surface to surface, and a request that omits the field may have the check recorded but never applied.

*Monitoring* should fire on the first `prefix_binding_mismatch` entry of a conversation. The total number of entries is a poor signal, because a single edit leaves a stale block that fails again on every later request that replays it.